**Q: I pick the custodian as book of record in `/pre-meeting`. What's left for the portfolio platform?**

In Claude for Financial Advisors, a second custodian read then carries the figures both systems could supply. The portfolio platform's read narrows to performance vs. benchmark, allocation vs. target and drift, and income and fees. It asks for no balances, holdings or household total, not even to reconcile against, and carries no alts fields. If that platform is also an alts platform, its alternative investments go to the held-away alts check, a separate second dispatch to the same platform. Because the platform's drift already counts them, their line says "not in AUM above" in place of "not in AUM/drift above".